**Q: Which tools does Claude get from the EDEN by Basecamp Research connector?**

The EDEN by Basecamp Research connector offers six tools:

- `generate_antimicrobial_peptides`
- `predict_immunogenicity`
- `create_dataset_upload`
- `create_dataset_download`
- `list_datasets`
- `delete_dataset`

The names of the first two match the connector's two capabilities from EDEN, Basecamp Research's biological foundation model: antibiotic design (EDEN-AMP) and vaccine target prioritisation (EDEN-Immunogenicity). The other four are named for dataset operations, namely upload, download, listing and deletion. The connector is listed in the Claude marketplace and is for research use only.